Staff at a London site and a Boston site read "03/04" on a protocol draft as two different days, and a clinical operations manager wanted to stop it from happening again. The fix is in FDA-Clinical-Protocol-Template.md, the NIH/FDA template included with the clinical-trial-protocol skill in Anthropic's anthropics/healthcare repository.

The template states that all versions should have a version number and a date. The date uses the international format, day then month then year, with the month written out; its example is 23 June 2015. On the title page the fields look like this:

```
Version Number: v.<x.x>
<Day Month Year>
```

The template explains that version control tracks protocol development, revisions and amendments, and ensures that all staff conducting the study use the correct version. With each revision, the version number and date in the footer of each page should also be updated.